A token broken into pieces or re-encoded inside a tool result gets past the protection in self-hosted Claude Managed Agents. Such a result is read by the model and is visible to anyone who can read the session's events, the worker among them. Normally the server gives the agent's identity JWT to neither the model nor the worker running shell and file tools, whichever of `auth` or `agent_token_header` the MCP entry uses. A plain repeat, such as in an MCP tool's error message, is what it replaces with `[agent token removed]`.